**`updated_at[gte]` isn't a legal Python keyword argument. How do I pass it to the Anthropic Python SDK?**

Write it as `updated_at_gte`. This lists Safety Cases through the Safety Cases API (beta, part of the Compliance API), using a Console Admin API key stored in `ANTHROPIC_ADMIN_KEY`:

```python
import os
import anthropic

client = anthropic.Anthropic(api_key=os.environ["ANTHROPIC_ADMIN_KEY"])

cases = client.beta.compliance.review.cases.list(
    updated_at_gte="2026-11-23T18:15:34Z",
    order_by="updated_at",
    order="asc",
    limit=100,
)

for case in cases:
    print(case.id, case.status.type, case.updated_at)
```

The `for` loop requests further pages on its own, so `limit=100` sets how many Safety Cases arrive per page, not how many the loop yields in total. These credentials are for the Claude API. On Claude Platform on AWS or Claude Models on Google Cloud (Anthropic managed), use your own credentials and base URL.